**Q: I've been clicking through Claude Desktop looking for the switch that lets our members export their data to another computer. Where is it? We use Claude for Government.**

The switch isn't in Claude Desktop. It lives in the Claude for Government admin portal, which you open in a web browser. From there:

1. Go to **Settings**, then **Config**, then **Product availability**.
2. Open the setting named **Export and import between computers**.
3. Turn the switch on.
4. Select **Save changes**.

The setting starts out off. Before you enable it, be aware that members export their data as a zip file that is not encrypted, and they choose where to save it.